Two published standards govern the swap of an identity provider's JWT for a Claude API access token. RFC 7523 covers the way in, since the JWT is presented through the `jwt-bearer` grant, while RFC 6749 §5.1 covers what comes back. Most developers never write this call, as the Anthropic SDK handles it, but it can be issued by hand to debug a problem or to work in a language the SDK does not support. In Workload Identity Federation, the endpoint is `POST /v1/oauth/token`.